# Three layers of a key change on Amazon S3

Enterprise Frontier Safeguards (EFS), which is in beta, can use customer-owned storage: a bucket in your own cloud account that you register with Anthropic as External Storage. On Amazon S3, Anthropic reaches the bucket by assuming IAM roles in your account. Suppose the bucket was activated, no workspace uses it yet, and you want it under a different KMS key. The change touches three layers.

**The roles.** Each role must be allowed to use the new key, with the single exception of `media-erasure`. The `transcripts` and `review` roles take extra care, because their write conditions name the key and need the new key there too.

**The key policy.** S3 Inventory delivers daily reports, and for that delivery the new key's policy has to let Amazon S3 call `kms:GenerateDataKey`. The key policy in your setup file shows the permission.

**The bucket.** Its default encryption is pointed at the new key, identified by key ARN. The key has to satisfy the bucket key requirements for setups built with your own tooling.

The layers are edited in that order, between two steps on Anthropic's side. Before the first edit, you delete the existing External Storage. After the last edit, you register the bucket again and activate it.

This procedure is for IAM roles that you created with your own tooling. Anthropic's CloudFormation template and Terraform file prepare the roles for one key and provide no supported way to use a different one. A setup whose roles have fixed names, such as `anthropic-efs-ingest`, isn't registered again either; it gets a new bucket created from the setup file.